An operations manager under cost pressure suggests telling bidders that the plant will need twice as many fasteners as it expects. Bigger numbers, he reasons, will bring lower prices.

The supplier-quote-request skill in Anthropic's Claude for Manufacturing plugin rejects this in its bid-comparability reference: "Never inflate the forecast to get a better price." The reference says an inflated forecast produces a price the supplier cannot hold. The renegotiation then arrives at the worst possible moment, usually once the alternate source has already been qualified and the leverage has moved.

What the request should carry instead is an accurate demand picture: historical usage over a stated window from the plant's ERP system, open demand currently on the books, and a forecast or estimated annual usage that is clearly labelled as a forecast.